An IT lead is writing a ticket that lists what the AWS account needs before his team runs the Claude apps gateway Terraform module from `examples/gateway/aws/terraform` in anthropics/claude-code.

The list begins with a VPC that has two or more private subnets in different availability zones, plus NAT egress. Next comes an ACM certificate for the internal gateway hostname. Bedrock model access must be enabled in the console, and the one-time use case form must be submitted. If the team uses cross-region `us.anthropic.*` profiles, model access is needed in each region that the profile spans.

Because several engineers will share the deployment, he also adds a remote backend for Terraform. One warning belongs on the ticket too: Terraform state holds secrets, so it must never be committed.